Backers leave comments on a crowdfunding site, and a Python function called `moderate_message` checks each one with Claude against a plain `unsafe_categories` collection. The developer now wants to tell Claude what every label means without hand-editing the prompt text.

Anthropic's `moderate_message_with_definitions(message, unsafe_category_definitions)` extends the original function for this purpose. Its second argument is a mapping from category name to definition, which it flattens into `{category}: {definition}` entries joined by newlines:

```python
unsafe_category_str = "\n".join(
    f"{category}: {definition}"
    for category, definition in unsafe_category_definitions.items()
)
```

That string goes inside the prompt's `<categories>` tags, and the backer's comment goes inside `<message>` tags. This is the relevant part of the f-string prompt sent to the Claude API:

```
Message:
<message>{message}</message>

Unsafe Categories and Their Definitions:
<categories>
{unsafe_category_str}
</categories>
```

Changing a rule afterward means editing one value in the mapping.